# How to Fetch a Skill by ID with curl on the Claude API

Use these steps when you know a skill's ID and want its Skill object from the Claude API at `api.anthropic.com`. The call is the Get Skill endpoint, `GET /v1/skills/{skill_id}`, which looks up exactly one skill.

**1. Set two shell variables.** Put your API key in `ANTHROPIC_API_KEY` and the skill's ID in `SKILL_ID`.

**2. Send the request.** The ID goes at the end of the URL, and the key travels as a Bearer token in the `Authorization` header.

```bash
curl https://api.anthropic.com/v1/skills/$SKILL_ID \
    -H 'anthropic-version: 2026-10-21' \
    -H "Authorization: Bearer $ANTHROPIC_API_KEY"
```

**3. Read the reply.** On success the status is 200 and the body is JSON. The example response looks like this:

```json
{
  "id": "skill_01JAbcdefghijklmnopqrstuvw",
  "created_at": "2024-10-30T23:58:27.427722Z",
  "display_name": "display_name",
  "latest_version_id": "latest_version_id",
  "source": {
    "type": "custom"
  },
  "type": "skill",
  "updated_at": "2024-10-30T23:58:27.427722Z"
}
```

Notice that the key `type` occurs at two levels. At the top level its value is `"skill"`. Inside the nested `source` object its value is `"custom"`. The fields `created_at` and `updated_at` both hold timestamps, here `2024-10-30T23:58:27.427722Z`. The remaining fields in the example are `id`, shown as `skill_01JAbcdefghijklmnopqrstuvw`, along with `display_name` and `latest_version_id`, which carry placeholder strings in this sample.